A marketing lead at a furniture company spends most of her day in Slack. When the team needs help drafting a campaign brief, she copies the discussion out of a channel, pastes it into a separate browser tab, asks Claude, and pastes the answer back. She wants Claude to be present where the conversation already takes place.

Claude Tag fits this need. It is a Slack integration that brings Claude into a team's Slack channels, where it appears as `@Claude`. In place of the copy-and-paste routine, she or anyone else in the channel can tag `@Claude` into the thread about the brief and assign it the task.

Her company needs a Team or Enterprise plan, since those are the plans on which Claude Tag is available. The setup and usage instructions are in the Claude Tag documentation on claude.com.